To begin dictating with Claude into other applications, a user turns on a setting called Dictate anywhere. It sits in Claude Desktop at Settings > Desktop app. Mac users must also grant two permissions when prompted, Accessibility access and Microphone access. The setting appears under the heading Quick write, which is the name of this beta dictation feature.